With a stored checkpoint of tree size 42, a scheduled script can ask the beta Access Transparency transparency log to prove that it still extends that signed statement:

```bash
curl --fail-with-body -sS -G \
  "https://api.anthropic.com/v1/compliance/transparency_log/consistency" \
  --data-urlencode "from=42" \
  -H "x-api-key: $ANTHROPIC_COMPLIANCE_ACCESS_KEY" \
  -H "anthropic-version: 2026-10-21"
```

The request goes to the consistency endpoint with the tree size in `from`. It authenticates with the same Compliance API key used for the Activity Feed, sent in the `x-api-key` header.